A plant controller reviewing two bids notices that one vendor seems overpriced on a small run yet oddly cheap on a large one. Nothing on the page explains the swing, and she suspects a one-time cost is hidden somewhere.

The Claude for Manufacturing plugin's supplier-quote-request skill describes this pattern in its bid-comparability reference. A supplier who buries $8,500 of tooling in the unit price at 1,000 looks expensive at 1,000 and cheap at 10,000, and the buyer cannot see why.

The reference therefore says the quote request must mandate that tooling and NRE (one-time engineering charges) be priced separately and never folded into the piece price. In the controller's next request, each supplier would show the unit price at each quantity on its own line and quote tooling and NRE apart from it.